**Two places to find caching rules**

Before relying on cached prompts in a Claude API application that uses thinking, a developer should learn what can invalidate the prompt cache, because invalidation is possible. Where to look depends on the feature. An application built on extended thinking has that feature's own caching rules to consult. For thinking in general, Claude Platform describes the invalidation causes next to the context window rules, in the topic called thinking context and caching.